A finance team lead is tired of break explanations that run to three paragraphs and still don't say which system did what. He wants each mismatch between the general ledger (GL) and the subledger explained in one line. The break-trace skill, in the GL Reconciler plugin of Anthropic's anthropics/financial-services repository, fixes a format for this.

Claude writes the root cause as a single sentence in the form "⟨side⟩ ⟨did what⟩ because ⟨reason⟩". The side is the GL or the subledger, and the rest says what that side did and why. One of the skill's own examples reads: "Subledger posted the trade twice (trade ids 88412 and 88419 are duplicates) — duplicate post, suppress 88419." The sentence goes into the `root_cause` field of the JSON object returned for each traced break.